Members of an organization can go on working with Claude for the rest of the current billing cycle even after an Owner or Primary Owner has ended the subscription. This is how cancellation of a Claude Team plan works: access runs until the current cycle finishes instead of stopping immediately, and no charge follows for the next cycle.